OCR, imaging, exports, and near-duplicate detection with threading are grouped together as heavy document jobs in an eDiscovery tool set available to Claude. They sit alongside other capabilities of the same set, such as document retrieval, tagging and summarization. Claude gets the ability to run them from Epiq Discover, the Claude marketplace listing for the Epiq Discover platform.